**Q: We already use Agent Skills in Claude Code and are now building a backend service on the Claude API. I assume we install the skill the same way, by dropping the folder into `.claude/skills/`?**

No, that directory is how Claude Code installs a project skill. On the Claude API, you install an Agent Skill (a folder of instructions, scripts and resources built around a SKILL.md file) by uploading it through the Skills API. Each surface has its own installation route: Claude Code uses a folder placed in `~/.claude/skills/` or `.claude/skills/`, claude.ai accepts a zip upload, and the API relies on the Skills API. For your backend service, the Skills API upload is the one that applies.